Code with Claude, Anthropic's developer event series, charges nothing for in-person attendance or for livestream access. Space is limited, however, and attendance was by application. The page for Code with Claude Tokyo, the event scheduled for 10 June 2026, stated that applications were closed and that accepted attendees would be notified via email in early April.